Two copies of the same MCP server, one for local testing and one for the hosted deployment, have drifted apart at the museum where Hana looks after the servers. She wants a single build that she can switch at launch.

The example server in the Node/TypeScript guide of Anthropic's mcp-builder skill, which applies only to projects already on v1 of `@modelcontextprotocol/sdk`, picks its transport from the `TRANSPORT` environment variable. It defaults to `stdio` for local use and runs streamable HTTP, for remote use, when the value equals `http`. The HTTP port comes from `PORT` and defaults to 3000. `runHTTP` and `runStdio` are the example's two startup functions.

```typescript
// inside runHTTP
const port = parseInt(process.env.PORT || '3000');

const transport = process.env.TRANSPORT || 'stdio';
if (transport === 'http') {
  runHTTP().catch(error => {
    console.error("Server error:", error);
    process.exit(1);
  });
} else {
  runStdio().catch(error => {
    console.error("Server error:", error);
    process.exit(1);
  });
}
```

Hana sets `TRANSPORT` to `http` on the host and leaves it unset locally.